# Worked example: baking Claude Code plugins into a container image

A team runs Claude Code on CI runners that can't clone repositories at runtime, and it needs the `code-formatter` plugin from `your-org/your-marketplace`. The tool for this is a seed, a plugins directory filled at build time. At startup Claude Code registers the marketplaces (plugin catalogs) found in the seed and loads plugin caches from it in place, with no clone. The same approach serves users who have no git-host account.

**Build time.** `CLAUDE_CODE_PLUGIN_CACHE_DIR` redirects installs from `~/.claude/plugins` to the seed path:

```bash
CLAUDE_CODE_PLUGIN_CACHE_DIR=/opt/claude-seed claude plugin marketplace add your-org/your-marketplace
CLAUDE_CODE_PLUGIN_CACHE_DIR=/opt/claude-seed claude plugin install code-formatter@your-marketplace
```

The result mirrors the layout of `~/.claude/plugins`: `known_marketplaces.json`, `marketplaces/<name>/`, and `cache/<marketplace>/<plugin>/<version>/`. The mount path doesn't have to match the build path.

**Runtime.** A different variable tells Claude Code where to read. The team puts this in the container's environment:

```bash
CLAUDE_CODE_PLUGIN_SEED_DIR=/opt/claude-seed
```

Had there been several seeds, their paths would be joined with `:` on Unix or `;` on Windows. For any given marketplace or plugin cache, the first seed that contains it is the one used.

**Enabling.** Being in the seed doesn't switch a plugin on. The team adds an `enabledPlugins` entry, which can live in managed settings or in the repository's `.claude/settings.json`:

```json
{
  "enabledPlugins": {
    "code-formatter@your-marketplace": true
  }
}
```

**Verification.** Inside the image, the team runs `claude -p` with `--output-format stream-json --verbose` and inspects the `plugins` list of the `init` event. A `path` such as `/opt/claude-seed/cache/your-marketplace/code-formatter/1.0.0` sits under the seed, which shows that the plugin loaded from there.